An MCP tunnel in Claude Enterprise stays in place until someone removes it. Its tunnel stack, the software installed on your cluster or host to serve the tunnel, keeps running in the meantime. The tunnel's tokens and its certificate authority (CA) also stay on that cluster or host. Removal is permanent, so it cannot be undone afterward.